**Q: Rebrand landed. How do I edit an existing design system in Claude Design?**

You can update it within standalone Claude Design at claude.ai/design. Go to your Claude Design organization settings and click the "Open" button next to the design system you want to edit. Then click the "Remix" button in the upper right corner, which opens the chat interface on the left side of the window. From that chat, you work with Claude to change the design system, the captured set of colors, typography, components, and layout patterns that Claude applies to new designs and decks. The feature is in beta on Pro, Max, Team, and Enterprise plans.